**Q: New to this plugin. Once the workers in a math-proof siege round hand back their answers, what happens to them?**

The judge takes over. In the math-proof plugin's siege skill for Claude Code, the judge is the sub-agent that writes each round's questions, and the workers are the sub-agents that answer them. Every round the judge does three things with the results. It reads the workers' answers, it rewrites the running summary, and it adds to a ledger of claims. Each claim in that ledger carries one of three marks: PROVED, REFUTED or OPEN. One of those claims is the run's goal, which is set in round 1.